**I've got basic summarize-and-replace working with Claude. But I'd love to keep the last few exchanges verbatim, and I also hate making users wait on the summary. Do I have to pick one?**

No, you can have both. On-demand compaction on the Claude API (beta, header `compact-2026-09-04`) replaces earlier messages with a signed summary block, and it has two variants that work together. Compaction that keeps recent turns leaves the last turns in your history word for word. Compaction in the background lets the conversation carry on while the summary is being written.

One more topic matters if your requests send thinking blocks back to the API. In that case, using either variant brings in the considerations covered under compaction and preserved thinking.